The Files API sits outside the reach of Claude for Foundation Models, a beta Swift package that conforms Claude to the `LanguageModel` protocol of Apple's Foundation Models framework. The package can surface only what Apple's provider protocol is able to represent, and the protocol cannot represent the Files API. Image input is a separate matter: with a model whose capabilities include it, an app passes image content through the framework's standard session API, and the package converts it to the Claude API's image format.